A systems administrator at an architecture studio has a ticket from the partners: they would like Claude to work without its memory when designers use the desktop app. The studio sends the app's inference through a provider it configures, and he needs the exact setting and the version it requires.

That arrangement is Claude Desktop on third-party (3P), and it has had an admin control for this since Anthropic's announcement of Dec 10, 2026. He adds one entry to `disabledBuiltinTools`:

```
mcp__memory
```

With that entry in place, Claude's memory is turned off outside Code. The version matters, because the `mcp__memory` entry works in version 19.9903.0 and later of Claude Desktop on third-party (3P). Before closing the ticket, he checks that the designers' machines run 19.9903.0 or a later version.